**Slack's Jaime DeLanghe and the problem of conversational knowledge**

Anthropic's series on building human-agent teams opened with a post about what Anthropic learned building teams with multiplayer AI. The second post, "Turning conversation into knowledge: how Slack builds human-agent teams," is a conversation with Jaime DeLanghe, Chief Product Officer at Slack.

DeLanghe came to Slack in 2017 to work on search and machine learning. Her mission was to turn workplace conversation into institutional knowledge, and she has held from the start that this goal depends on people working in the open. Working in the open means that conversations, decisions and work in progress stay in channels that anyone at the company can read and search.

For years, the hope that conversation would accumulate into organizational knowledge went unmet. The article calls workplace conversation the "exhaust" of people working together, and DeLanghe is blunt about what became of it: "I have so many research papers from the early days at Slack that showed that, actually, no, conversation doesn't turn into knowledge." She adds that "really it's just a lot of stuff that just hangs out there and people still have to repeat themselves." According to the article, making sense of all that exhaust was not humanly possible, and it is now an agent's job.

DeLanghe extends her case for openness to agents in her essay "The Work is the Conversation." There she argues that the conversation around the work is the context agents need in order to be useful, and that with this context they can finally help reach the decades-old goal of turning scattered knowledge into productivity.